`github.com/anthropics/anthropic-sdk-go/v2` is the path of the Anthropic Go SDK for the Claude API. The same string, including the `/v2` suffix, serves both `go get` and the import statement. Once imported, the package is referred to as `anthropic`, as in `anthropic.NewClient()`. The quickstart initializes a module named `claude-quickstart`, puts its code in `main.go`, and executes it with `go run .`.

```bash
mkdir claude-quickstart && cd claude-quickstart
go mod init claude-quickstart
go get github.com/anthropics/anthropic-sdk-go/v2
```

```go
import "github.com/anthropics/anthropic-sdk-go/v2"
```